`baa_confirmation_required` tells you to switch from the Admin API to the Claude Console. It can come back from the request that creates an Enterprise Frontier Safeguards (EFS) workspace linked to a customer on Claude Platform. When it does, follow **Create workspace** on the Console's Workspaces page and select **Use this workspace exclusively for one of your customers**, **Enterprise Frontier Safeguards**, the customer's bucket for both storage settings, and any key.